**Before I go regenerate certificates: is `refused inner TLS handshake` in the MCP tunnel proxy's log a certificate problem? We're on Claude Enterprise.**

Check the domain before you touch any certificate. The log line carries a `tunnel_domain` value. Have an Owner open the tunnel's page from **Organization settings > Tunnels** in claude.ai, and compare the two. A difference means that your install has a wrong value, and the fix is the procedure for correcting a wrong tunnel domain or ID.

A rejected certificate shows up under another message: `tls handshake failed`, repeated for each request, means that Anthropic rejects the proxy's certificate.